# Troubleshooting repository errors in a Claude Code project

In a Claude Code project (public beta on Pro, Max, Ultra, Team, and Enterprise plans), Claude coordinates work by starting threads, which are parallel sessions that each handle a task. Four messages tell you that a thread or the project can't reach a repository.

**"Couldn't start the session — Claude doesn't have GitHub access to this project's repository"**
This one appears before the thread starts. The Claude GitHub App is not installed on that repository, is suspended, or isn't linked to the GitHub account you connected.

**"Unable to access your repository"**
A thread reports this when its clone fails. Three causes are possible: GitHub rejected the clone, no repository was found under the name the project has, or the thread was told to start from a branch that doesn't exist.

*Fixing GitHub access for either message:* click the button that comes with the message, for example **Install on GitHub** or **Select repositories**. When the message has no button, go through the GitHub access setup for the project. Once access is fixed, ask Claude in the project conversation to start a new thread for the same work.

**"Unable to connect to repository" with "Claude couldn't reach GitHub to fetch your repository"**
Wait a moment, then ask Claude in the project conversation for a new thread that does the same work.

**"Unable to connect to repository" with "Claude couldn't access your repository or environment"**
Two conditions must hold. Your GitHub account needs push access to the repository, and the environment must still exist. Check both in **Project settings > Environment** and retry.

Because "Unable to connect to repository" has two variants with different fixes, read its second line before acting.